**Is my Claude GitHub workflow's auth error caused by a stale cloud key?**

*Our Claude Code GitHub Actions job can't authenticate to Amazon Bedrock. I figured a stored access key had gone bad and needed rotating.*

In this setup the repository holds no long-lived cloud credential. When Claude Code GitHub Actions runs through Amazon Bedrock, Google Cloud's Agent Platform or Microsoft Foundry, GitHub issues the workflow an OpenID Connect (OIDC) token, and your cloud provider exchanges it for credentials. Authentication errors therefore usually trace back to an OIDC misconfiguration. Three things are worth checking: that the workflow has the `id-token: write` permission, that the repository condition in the cloud-side trust configuration matches your repository exactly, and that the workflow's secret names match the secrets you added.